A developer at a corporate training firm has written code that creates breakout rooms in a Zoom meeting. The instructors now want time limits, self-selection and size caps, and he wonders whether each one needs its own call.

The Zoom Windows Meeting SDK gathers these settings in one struct. As the Zoom plugin's breakout rooms example shows, the app declares a `BOOption`, fills in the fields it wants, and passes the whole struct to `SetBOOption` on `IBOCreator`, the interface of the Creator role that the host receives. The call returns a bool, so the code can tell whether the configuration was accepted.

```cpp
if (!creator) return;

BOOption option;
option.IsBOTimerEnabled = true;
option.timerDuration = 15;
option.IsParticipantCanChooseBO = true;

bool success = creator->SetBOOption(option);
std::cout << "[BO] Configure options: " << (success ? "OK" : "FAILED") << std::endl;
```